**I assumed Anthropic's data plugin only works with Snowflake and basically just writes SQL. Is that about right?**

It's broader than that on both points. The data plugin in the anthropics/knowledge-work-plugins repository queries, visualizes and interprets datasets. Writing SQL is part of it, and there is a `/data:write-query` slash command, but it also runs statistical analysis, builds dashboards and validates your work before you share it. Snowflake is one of seven listed connectors; the others are Databricks, BigQuery, Definite, Hex, Amplitude and Jira. Connectors wire Claude to those external tools via MCP servers.